A contractor inherits a Python agent that answers questions about a museum's exhibits. The old configuration holds the agent's standing instructions in two places, `custom_system_prompt` and `append_system_prompt`, and she must move the project to a newer SDK release. She cannot tell which of the two fields to keep.

Neither survives under its old name. Version 0.1.0 of the Claude Agent SDK for Python merged both into a single `system_prompt` field for simpler configuration, and listed the merge as a breaking change. The system prompt is the set of standing instructions that shapes the agent's behavior. She removes the two old fields and configures `system_prompt` on `ClaudeAgentOptions`. The same release stopped including the Claude Code system prompt by default, so if the agent relied on it, she requests it through the merged field:

```python
system_prompt={"type": "preset", "preset": "claude_code"}
```